# How to Create and Configure Queues with the Zoom Contact Center API

These steps use endpoints from the Contact Center reference in the partner-built Zoom plugin (anthropics/knowledge-work-plugins). Paths are relative to `https://api.zoom.us/v2`, and names in parentheses are operation IDs. The order shown is one possible sequence.

1. **Find a template.** GET `/contact_center/queue_templates` lists queue templates, and GET `/contact_center/queue_templates/{queueTemplateId}` (`getQueueTemplate`) fetches one.

2. **Create queues in bulk.** POST `/contact_center/queues/batch` batch-creates queues with a template. DELETE on the same path batch-deletes queues.

3. **Assign agents.** POST `/contact_center/queues/{queueId}/agents` (`assignQueueAgents`) assigns them, and GET on that path (`getQueueAgents`) lists them. To change one agent, send PATCH (`updateQueueAgent`) to `/contact_center/queues/{queueId}/agents/{userId}`. DELETE there (`deleteQueueAgent`) unassigns the agent.

4. **Set operating hours.** At `/contact_center/queues/{queueId}/operating_hours`, read the hours with GET (`getAQueueOperatingHours`) and update them with PATCH (`QueueOperatingHoursUpdate`).

5. **Attach dispositions.** Individual dispositions and disposition sets are separate resources. Each is listed with GET and assigned with POST, then unassigned with DELETE by its ID:

```
POST   /contact_center/queues/{queueId}/dispositions
POST   /contact_center/queues/{queueId}/dispositions/sets
DELETE /contact_center/queues/{queueId}/dispositions/{dispositionId}
DELETE /contact_center/queues/{queueId}/dispositions/sets/{dispositionSetId}
```

6. **Configure interrupts.** PATCH `/contact_center/queues/{queueId}/interrupt` (`updateQueueInterrupts`) updates the queue's interrupt settings. A menu-based interrupt uses `/contact_center/queues/{queueId}/interrupt_menu`, where POST (`assignQueueMenuBasedInterrupt`) assigns it and DELETE (`deleteQueueInterruptMenu`) deletes its configuration.

Check the Zoom API Hub page for each operation before implementation, because scopes are defined per operation.